**Credentials and settings that a Claude Desktop on 3P export leaves out**

A Claude Desktop on third-party (3P) export saves a user's data to a zip file for a new device. It doesn't move:

* Sign-ins, saved API keys, and connectors
* Tool permissions such as **Always allow** and **Blocked**
* Desktop extensions
* Plugins other than those the user uploaded, marketplaces, and plugin settings
* Environment variables for Code sessions
* App preferences such as language, theme, and notifications